A DevOps engineer at a translation-service company is scripting the connection of the company's own storage bucket, part of offering Anthropic's safeguards to business clients. His draft passes a user profile ID on every call and runs the key steps from start to finish.

Both choices need changing. When a company that offers Enterprise Frontier Safeguards (EFS) on Claude Platform connects its own bucket through the Admin API (step 3 of setup), it follows the Admin API steps for customer-owned storage with two specific settings. The request that registers the bucket carries no user profile ID. If the company uses a customer-managed key, which is optional, it creates and validates the key and stops before the attach step. Attaching a customer-managed key is permanent. The part of the storage setup that happens in the company's cloud account still has to be done.